Three minutes before a call with his chief executive, an in-house litigator at a logistics company realizes he cannot say how many disputes are open or which of them are falling behind.

This is the moment that `/portfolio-status`, a skill in the litigation-legal plugin of Anthropic's claude-for-legal repository, was written for. Its description names the requests that should trigger it: "where do we stand", "how many open matters", or any wish for a rollup or status across all active matters. The skill sets out its purpose as "One read that answers: what do I own right now, what needs attention, and what's slipping?"

The output is scannable by design, built "for a counsel who has three minutes before their next call." He types `/portfolio-status` or asks one of those questions, then reads tables and short flag lists while the call is still connecting.